**Q: When the Python Agent SDK reports a rate limit change, how can I tell which limit it's talking about? I assumed there was just one.**

There are several windows, and `RateLimitInfo.rate_limit_type` says which one applies. `RateLimitInfo` is the state object that the Python Agent SDK (`claude-agent-sdk`) places in the `rate_limit_info` field of a `RateLimitEvent`. The field's type is `RateLimitType | None`, with these values:

```python
RateLimitType = Literal[
    "five_hour", "seven_day", "seven_day_opus", "seven_day_sonnet", "overage"
]
```

So the window is `"five_hour"`, `"seven_day"`, `"seven_day_opus"`, `"seven_day_sonnet"`, or `"overage"`. The field defaults to `None`, so your code should also handle an event in which no window type is given.